A solo in-house attorney has just learned that a new customer survey tool requires an impact assessment. She has a meeting in ten minutes and wonders whether she must begin now or can return to it later.

Either choice works with the use-case-triage skill of the privacy-legal plugin in Anthropic's claude-for-legal repository. After a PIA REQUIRED or DPIA MANDATORY result, the skill tells Claude always to offer the Privacy Impact Assessment (PIA) right away:

> "Want me to start the PIA now? I can run the intake questions and produce the assessment document without you needing to run a separate command."

On a yes, Claude is to load the `pia-generation` skill in the same conversation and pass along the activity description and any triggers already identified. On a no, the triage result stands, and she can run the PIA at any time:

```
/privacy-legal:pia-generation [activity]
```